Switching which instruction files Claude Code loads takes effect with your very next message and carries into all new sessions. You might want `CLAUDE.md` files alone (`claude-md`), `CLAUDE.md` and `AGENTS.md` together (`claude-md-and-agents-md`), or just the managed `CLAUDE.md` and auto memory at launch (`managed-only`). Left unchanged, Claude uses `claude-md-or-agents-md`, reading `AGENTS.md` only when the working directory and its parents lack a `CLAUDE.md` or `CLAUDE.local.md`. The control for all four is **Project instructions**, in the settings panel that `/config` opens in a terminal session on v2.1.277 or later.